Suppose a file-writing tool runs against Claude Models on Google Cloud and the developer wants to see the file content as it is produced. Both the Google managed and the Anthropic managed versions allow this in the Messages API, and no Claude model is left out. Because the API streams the tool's input before buffering or validating it, broken or partial JSON is possible. Setting `eager_input_streaming` to `true` on the user-defined tool in a streaming request activates this feature, fine-grained tool streaming.